`server.addr` is the setting that changes the address and port on which a self-hosted Claude Managed Agents server accepts API requests. The server uses a single address and port for these requests, and the default is `127.0.0.1:8400`, which only the same machine can reach. This API listener is on by default. Two further listeners exist, a Prometheus metrics endpoint and a listener for the egress gateway, and the server opens each one only if you turn it on.